A solo tax preparer asks what went wrong in a client's costing run and dreads a list of hundreds of trivial entries burying the few that matter. The tres-cost-basis skill in the TRES Finance plugin for Claude Code tells Claude how to keep such a list readable.

Financial issues, the problems detected during cost basis calculation, are grouped by severity, and HIGH issues come first. LOW issues are summarized as a count instead of being listed one by one. The reason lies in the most common pattern: a handful of HIGH severity `missing_fiat` issues, where a sub-transaction has no fiat price, together with many LOW severity `result_was_rounded` issues, which record minor rounding. The preparer sees the missing prices at the top and a single number for the rounding notes.